`anthropic-version` is a required request header for the beta Safety Cases API, the part of the Compliance API that lists, reads, and responds to Safety Cases from Anthropic. The requirement has no platform exception. It holds on the Claude API, on Claude Platform on AWS, and on Claude Models on Google Cloud (Anthropic managed), and it applies to each request.